**Confirming that add-on scanning was switched on**

Jun leads operations at a marketing agency whose staff are starting to use many skills and plugins with Claude. He asked a fellow administrator to turn on security checks for them and would like to see that the change went through without chasing a reply.

The Compliance API shows it. Jun calls `GET /v1/compliance/activities` and looks at the `updates` array of `ClaudeOrganizationSettingsUpdated` activities for the type `claude_ai_skill_plugins_scanning_enabled`, which records a change to the organization's skill and plugin security scanning setting.

```json
{
  "type": "claude_ai_skill_plugins_scanning_enabled",
  "previous_value": false,
  "current_value": true
}
```

The `previous_value` field gives the state before the change and `current_value` the state after it. Both are optional and hold a boolean or null, so any code Jun writes should not assume that either is always `true` or `false`.